**Prompt cache TTL buckets**

Claude Code sorts the requests behind a Claude Agent SDK agent into two buckets for prompt cache TTL, the length of time a cache entry lasts. The main conversation bucket holds your own turns together with the helpers that Claude Code runs inline with them. The other bucket holds requests made outside that conversation, such as subagents, and has a separate control. `promptCacheTtl` sets the first bucket and `subagentPromptCacheTtl` sets the second.